The SDK's `stream()` and `list()` methods for session events are the preferred way to receive events from Claude Managed Agents in Python. Both live in the `beta` namespace of the client:

```python
client.beta.sessions.events.stream
client.beta.sessions.events.list
```

They handle timeout and retry sanely. A poll loop written over raw HTTP with `requests` or `httpx` lacks a built-in total wall-clock timeout and needs its own deadline logic.